**Q: My schedule is a mess right now. Between work and family I get maybe a few free minutes here and there. Do I have to block out one long session for Claude 101?**

No long block is required, because Claude 101 is self-paced. The course, which is on Claude Academy and introduces Anthropic's AI assistant Claude, can be finished in one sitting if you prefer, but you're equally free to take your time with it.

Anthropic's education team suggests a slower rhythm for those who want it: let an idea sink in, try it on your own work, ask Claude about it, and move on once you're ready. For a sense of scale, the Orientation lesson takes about 5 minutes.